**Docker Compose commands for a compromised tunnel, in sequence**

Docker Compose installs of a Claude Enterprise MCP tunnel use two commands early in a compromise response, both run in the install's deployment directory. The first saves the logs:

```bash
(umask 077; docker compose logs --timestamps > ~/tunnel-logs.txt)
```

The second stops the tunnel stack and cuts open calls. Run it as soon as the Owner has archived the tunnel, and not before:

```bash
docker compose down -t 0
```